**What version of Claude Code do I need so my sessions can message each other? I switch between a Mac and a Windows PC.**

That feature is cross-session messaging, and its minimum version depends on the operating system. macOS and Linux need Claude Code v2.1.224 or later, and Linux inside WSL 2 counts as Linux. Native Windows needs v2.1.234 or later.

How you authenticate matters too. With an API key, messages travel only between sessions on the same machine, so the Mac and the PC couldn't reach each other. Amazon Bedrock, Claude Platform on AWS, Google Cloud (Anthropic managed), Google Cloud (Google managed), and Microsoft Foundry have that same-machine limit as well, and they raise the minimum to v2.1.248.